Four needs point to the same Claude Enterprise feature. You might charge Claude spend back to a client-matter number, cost center or similar code. You might want a single figure covering several claude.ai projects. Your codes may live elsewhere, with claude.ai expected to reflect them. Or the project count may be too large for manual labeling. Project tags, currently in beta, address these, and setting them through the Admin API handles the last two in particular.